**We upgraded our self-managed Kubernetes cluster and Claude API token exchanges started failing with a signature error. Nothing changed in the pod spec. What happened?**

If your Workload Identity Federation (WIF) issuer uses `inline` JWKS keys, the upgrade may have rotated the cluster's service account signing key. Inline mode means you pasted the keys into the issuer yourself, and keeping them current is your responsibility. Until the new JWKS is pushed to Anthropic, exchanges fail with a signature error.

Pull the current keys from inside the cluster:

```bash
kubectl get --raw /openid/v1/jwks
```

Then update the federation issuer with the contents of the returned `keys` array. Rotation of this key is rare and typically happens only during cluster upgrades, so add this refresh to your upgrade checklist.